**Giving an agent the tools of a remote MCP server**

To let an agent call GitHub through MCP in Claude Managed Agents (beta), its definition has to say two things: where the server is, and that the agent uses the server's tools. The address goes in one argument and the tool entry in another, joined by a shared name. These are the Python arguments to `client.beta.agents.create`:

```python
mcp_servers=[{"type": "url", "name": "github", "url": "https://api.githubcopilot.com/mcp/"}],
tools=[{"type": "mcp_toolset", "mcp_server_name": "github"}],
```

The first is the `mcp_servers` declaration, and the second is the `mcp_toolset` entry, whose `mcp_server_name` carries the same value as the server's `name`.